**Project `CLAUDE.md` in Claude Code**

`CLAUDE.md` is a project's instruction file for Claude Code. It shapes how Claude works in that repository, and it is the place for the project's conventions, its common commands and its architectural context. Claude Code loads the file into context at session start, so the instructions are present from the beginning of a session. The file sits next to the project's `.claude/` directory.